Client-side validation is how the Claude Python and TypeScript SDKs deal with constraints that structured outputs do not support, such as `maximum` or `maxLength`. Structured outputs hold Claude's responses to a JSON schema. Given a Pydantic model in Python or a Zod schema in TypeScript, the SDK removes the unsupported constraints from the schema it sends to the API and then checks them itself. This handling does not extend to a raw schema placed in `output_config`, which is sent unchanged.